A network team that filters outbound traffic has to let users' devices reach `accounts.google.com`, `oauth2.googleapis.com`, and `bigquery.googleapis.com` over HTTPS if the organization runs Claude Desktop on third-party inference and wants Claude to work with its BigQuery data. These three hostnames are the network requirement for Google's remote BigQuery MCP server, which an admin adds as a managed MCP server.